An AWS administrator preparing an IAM principal for a colleague who will manage customer-managed encryption keys (CMEK) on Claude Platform on AWS can go task by task. Viewing keys takes two permissions, `aws-external-anthropic:ListKeys` and `aws-external-anthropic:GetKey`. Adding a key takes one, `aws-external-anthropic:RegisterKey`. Signing in takes `aws-external-anthropic:AssumeConsole`. All four go on the principal that the colleague signs in with.